`CF_REGION` is the example name that LEARNINGS.md, in Anthropic's archived riv2025-long-horizon-coding-agent-demo repository, gives for a separate, non-exported Makefile variable that holds the target region and is passed explicitly only where needed. It is one of three recommendations against an exported shell `AWS_REGION` overriding the Makefile's default. The other two are removing `export AWS_REGION` from the Makefile's top level and stating in the README that deployers must either override the region on every `make` invocation or run:

```bash
unset AWS_REGION
```